The web developer for a dental supplies wholesaler gets a vague ticket: "Sales numbers in the ads look off, please fix." He needs a concrete list of what is missing before he touches any tags.

The Adspirer Marketing Analytics plugin for Claude offers a command that produces such a list:

```
/tracking-audit
```

Conversion tracking is the setup that records when an ad leads to an action such as an order. Adspirer's listing describes the command as a read-only audit that grades conversion tracking across the user's ad platforms, GA4 (Google Analytics 4), Tag Manager and the Meta Pixel, and lists the gaps to fix. The developer gets a grading and a list of gaps to work from. The repairs remain his to make, since the audit only reads and Adspirer says the plugin never changes the user's accounts.